After Tuesday's prompt change, the assistant in a translation agency's project tool started producing worse handoff notes. The developer wants new work to run on the earlier setup while she investigates.

Managed Agents on Claude Platform keeps each change to an agent as an immutable version, numbered with a sequential integer. A session can be pinned to one of them by passing an object as `agent` in place of a string ID. With the Python SDK:

```python
session = client.beta.sessions.create(
    agent={"type": "agent", "id": agent.id, "version": agent.version},
    environment_id=environment_id,
)
```

Here `agent` is the response saved from the known-good create or update, since `agents.create()` and `agents.update()` both return `version`. The value is an integer, and it is worth storing next to the agent ID. A plain string ID would select the latest version instead, which is the one that regressed.